The `@modelcontextprotocol/sdk` package provides the `Client` whose data the beta MCP helpers of the Anthropic TypeScript SDK convert for the Claude API. MCP stands for Model Context Protocol. `Client` is imported from `client/index.js` and `StdioClientTransport` from `client/stdio.js`. After `connect()` resolves, the client offers `getPrompt()`, `listTools()` and `readResource()`.

```typescript
import { Client } from "@modelcontextprotocol/sdk/client/index.js";
import { StdioClientTransport } from "@modelcontextprotocol/sdk/client/stdio.js";

const transport = new StdioClientTransport({ command: "mcp-server", args: [] });
const mcpClient = new Client({ name: "my-client", version: "1.0.0" });
await mcpClient.connect(transport);
```